**Q: I figured the prior-auth-review-skill verifies the provider first, then the diagnosis codes, then looks up coverage, one after another, working from what Claude already knows of the steps. Correct?**

No on both counts. Anthropic's skill in the anthropics/healthcare repository tells Claude to run the NPI, ICD-10 and CMS Coverage MCP calls in parallel during Subskill 1 (Intake & Assessment) "for optimal performance." Those connectors handle provider verification, diagnosis code validation and Medicare coverage policy lookup. The skill also says: "Don't execute from memory." Claude must read the actual subskill markdown file, such as `references/01-intake-assessment.md` or `references/02-decision-notification.md`, and follow its instructions.